**Which tools does SciSpace expose to Claude?**

SciSpace for Claude provides two tools, `search-papers` and `add-column`. The names line up with the two jobs that its Claude marketplace listing describes. One job is searching research papers by topic or research question, with the studies shown in an interactive table in Claude. The other is building an evidence table by adding AI-generated columns, such as methods used or limitations, to those results. No other tools appear in the SciSpace listing.